**I'm in IT. A user wants their pre-update Claude for M365 chats back on Windows. How risky is the restore, and can I roll it back?**

The restore is meant for IT administrators: you run it on the affected PC, in a PowerShell session signed in as the user. It copies the earlier store, meaning the add-in's data from before the Microsoft 365 update, and leaves that store's own folders unchanged. The current store's folders are renamed rather than replaced, so the swap can be undone.

Tell the user about two limits. The add-in reads one store at a time, so chats created since the update don't appear while the earlier store is in place. Undoing the swap also takes the copies out of the add-in, together with anything the user created in them.